An enterprise on Claude Platform may want to keep its data in Anthropic-managed storage while stopping Anthropic's reviewers from examining what automated safety monitoring finds. The beta offering Enterprise Data Controls does that by allowing Anthropic Human Review to be switched off. An enterprise that would rather supply the storage itself and have its own team carry out the review uses Enterprise Frontier Safeguards (EFS). For eligible enterprise organizations, access to the two comes through the Claude Console's Programs page, where the terms are accepted.